**Decision guide: does a finding block the quote package?**

The `supplier-quote-request` skill in the Claude for Manufacturing plugin sorts what Claude finds into blocking conditions and listed gaps. These questions show which way a finding goes.

**Do the revisions agree?** The skill has Claude check four places: the drawing's title block, the document library (M365 metadata or the library's own record), the item master in the ERP (enterprise resource planning) system, and the open purchase orders and sales orders that show the revision the current demand was ordered against. If the library and item master disagree, the finding blocks.

**Is the ERP's revision location known?** The profile's `### ERP scope` section says whether revision lives in a named field, in the item-ID suffix with its pattern, or not in the ERP. Claude is told never to infer it. Absent a setting, the instruction is to state that the location is not set and that the check could not use the ERP.

**Is there a sign of restricted data?** Four signs are listed: an ITAR or EAR marking in the title block or border; a distribution statement or "export controlled" in a document header; a customer program recorded in `## Plant context` during `onboarding` as defence, space or controlled; and a supplier absent from the plant's cleared list for that program. Restricted data is reported as blocking, with what was found, where it was found, and the open question. That question usually concerns the candidate supplier's required registration and whether an export authorization covers the disclosure.

**Is it anything else?** The finding goes on the missing-items list and the user decides. A missing lead-time requirement is the skill's example, because the worse bid it produces shows up at once, whereas the two blocking harms surface much later and land elsewhere.